**`invalid_request_error` for a marked oversized image**

`invalid_request_error` with HTTP status 400 is the Claude Messages API's response when an image block sets `"transformations": {"oversized_image": "error"}` and the image would be resized. The message states the image's dimensions and the largest dimensions that fit. That target is the biggest size, at the image's aspect ratio, accepted by every model named on the request. Rescale to it and send the request again.

```text
messages.0.content.0: image dimensions 1920x1080 exceed the maximum image size of a model named on this request and would be downsized to 1456x819; scale the image to at most 1456x819 or set the image's oversized_image setting to "downsize"
```